`allowedWorkspaceFolders` is a managed configuration setting for Claude Desktop on third-party (3P). It restricts which paths users may attach as workspace folders, the local folders that a user adds to a session so the agent can work with the files in them. Given a list of roots, the app lets users attach only folders inside one of those roots.

```json
["~/Documents/Claude", "/Volumes/Shared/Projects"]
```

With this value, a folder under `~/Documents/Claude` or under `/Volumes/Shared/Projects` can be attached, and a folder outside both cannot.